**Traffic routing selection for the Enterprise Plan**

Enterprise Plan users on usage-based billing can select their traffic routing location, which is where Anthropic routes their customer traffic. Anthropic describes this option for Enterprise Plan users specifically on usage-based billing. Alongside it, Anthropic notes that data is stored in the US, and that data may also be processed for internal processes (safety-related review, product support or incident response, for example) in countries where Anthropic or its affiliates operate.